Scores fell after Ingrid joined two agents in a utility company's billing assistant, and her instinct is to start rewriting the prompt immediately.

Anthropic's single-agent-loop-kit says to wait. In its merge step, when the result is worse, the traces of the tasks that got worse are read before anything is changed. The usual causes are a rule lost in the merged prompt, or a tool description that no longer says when to use it. Claude is told to recommend the fix and, if the person agrees, make it and rerun as the next variant. A fix is treated as a change like any other, with its own variant and its own comparison. If the result is still worse after a fix, the step has Claude recommend reverting and note what was learned in `PLAN.md`.